**`_journal_lock`: what it covers and what it leaves free**

`_journal_lock` is a `threading.Lock` in Anthropic's Python orchestration mode example for the Claude API, where many threads save subagent results to one JSON journal. Inside the `journaled` helper it is held for the persist step alone; the cache lookup and `compute()` (the subagent run) happen outside it. While holding it, the code reloads the journal, adds the key, writes a `.tmp` file and renames it with `os.replace`, atomic on POSIX and Windows.

```python
with _journal_lock:  # fan-out writes from many threads
    journal = _load_journal()
    journal[key] = result
    temp = f"{JOURNAL_PATH}.tmp"
    with open(temp, "w") as file:
        json.dump(journal, file)
    os.replace(temp, JOURNAL_PATH)  # atomic on POSIX and Windows
```